# Practice Set: Where Does This Message Go?

Each exercise assumes an agent on Claude Fable 5.2 through the Claude API. The model has preserved thinking, so `thinking` blocks stay valid only while `system`, `tools` and earlier messages are replayed unchanged, and new information is appended at the end.

**1. The agent must read a team wiki file that many people can edit, plus the user's own style guide.**
The style guide is something the user expects Claude to follow, so a user message may carry it. The wiki file is text the user wouldn't expect Claude to trust, and such text travels only in a `tool_result`. Stored memory is treated the same way.

**2. A calendar plugin has shut down. A teammate deletes its tool from `tools`.**
Restore the definition. Withdrawal is announced with a `tool_removal` block inside an appended `role: "system"` message while the entry remains in the array. Should a call to that tool still arrive, answer it with an ordinary "not available" error.

**3. The last assistant turn is paused and ends in a server-tool result. The harness sends the `tool_removal` message immediately and gets a 400.**
A system message that carries a tool change has to follow a user message, such as the `tool_result` turn. In this position a text-only system message would be accepted, but a tool change is not. Resume the paused turn, then send the change.

**4. Which of these system messages need a beta: plain text, one with `clear_at`, one with `tool_removal`?**
Plain text needs none on Claude Fable 5.2. The `clear_at` field, which scopes a message to one turn, uses `mid-conversation-system-clear-at-2026-08-21`. Both `tool_removal` and `tool_addition` use `mid-conversation-tool-changes-2026-07-01`.